**Case study: an infrastructure team weighs the Field monitor template in Claude Managed Agents**

A five-person infrastructure team had been taking turns compiling links for its Monday meeting, and the rotation kept lapsing. One engineer compared the chore with Field monitor, the Claude Managed Agents quickstart with the console key `field-monitor`, which scans software blogs for a topic and writes a weekly what-changed brief.

*Coverage.* The team mostly read Hacker News and lab blogs. Field monitor's prompt directs searches at arXiv, Hacker News, lobste.rs and high-signal blogs, naming OpenAI, Anthropic, DeepMind and well-known substacks. It works from two inputs: a topic, and a lookback window that is 7 days by default. A one-week window matched the meeting cadence.

*Timing.* The stock deployment runs on Mondays at 9:00 Pacific:

```yaml
schedule:
  type: cron
  expression: "0 9 * * 1"
  timezone: America/Los_Angeles
```

The meeting was at 14:00 Pacific, so the engineer saw no reason to touch the cron expression or the time zone.

*Model.* The template selects `claude-opus-5-6` at low effort. Both values are nested keys of a `model` object in the agent's frontmatter, which also tags the agent with the template name:

```yaml
model:
  id: claude-opus-5-6
  effort: low
metadata:
  template: field-monitor
```

*Amount of material to review.* The quickstart presents two files. `agent.md` holds the agent definition, including the model block and the prompt, and `deployment-weekly-field-digest.yaml` holds the terms of each run, including the schedule. The engineer read both before the next meeting and recommended adopting the template, since the purpose, sources and timing all lined up with the manual routine.